A managing director is preparing slides for her board and wants a page on the company's leading products, followed by a proposal to change prices. The product figures come from QuickBooks and look tidy.

The QuickBooks report traps file in Anthropic's Small Business plugin treats this as a place where a serious error can slip in. In its example, product detail covered about 4% of the quarter's income. The file says that a margin analysis, a price recommendation or a board-facing "top products" section built on that 4%, while implying it describes the whole company, is "the same error as a 100% gross margin, arriving by a different door."

To avoid it, the plugin's skills total the product breakdown, compare it with income for the same period, and state the share covered ahead of any conclusion when it falls materially short.